Whether a Claude Managed Agents session gets a cost cap is decided when the session is created. In this beta API, a session that starts without a cap can never gain one later, and a session whose cap is removed stays uncapped. To give a session more room while keeping a limit, raise the value. Dropping the limit permanently means sending `budget` as `null` through UpdateSession, `POST /v1/sessions/{session_id}`.